Lena volunteers for a food bank and maintains its shift-scheduling app, which is a dynamic app rather than a plain HTML file. Some evenings the app is already up on her machine when she asks for a test, and other evenings it isn't. She wants to know how that changes the approach.

Anthropic's webapp-testing skill, in the anthropics/skills repository, gives Claude a decision tree that splits dynamic web apps on exactly this point. If the server is not running, Claude runs the helper's usage command:

```bash
python scripts/with_server.py --help
```

It then uses that helper, which manages server lifecycle, together with a simplified Playwright script.

If the server is already running, the tree points to the reconnaissance-then-action pattern: navigate and wait for `networkidle`, take a screenshot or inspect the DOM, identify selectors from the rendered state, then execute actions with them.